**How permanent are Claude models? Writing a multi-year maintenance plan for an app on Claude Platform on AWS.**

Treat them as temporary. Anthropic retires older Claude models on a regular basis as safer and more capable ones launch, so the model your app calls today won't be available indefinitely.

Anthropic publishes a list of all API deprecations, along with recommended replacements, on its model deprecations page:

https://platform.claude.com/docs/en/about-claude/model-deprecations

A sensible plan includes a recurring check of that list and time set aside for moving to the suggested successor. New models typically reach Claude Platform on AWS the same day as the Claude API. Before switching, check retention terms too: Covered Models such as Claude Opus 5.6 require 30-day data retention unless your organization qualifies to use them under Zero Data Retention.